Claude's in-chat preview of a Word document that it creates shows only the basic structure. The full formatting, color-coding and design elements are in the actual file and do not appear in the preview. To see the document's true form and to make edits, the user should download the file and open it. This matters for outputs such as a literature review roadmap that was requested with color-coding by study type.